**`provider.signed_principal` and `subject` on Claude Platform on AWS**

`provider.signed_principal` contains the ARN of the IAM principal behind a flagged message, and AWS signs it. The field belongs to the `federated_actor` that the beta Safety Cases API returns as `actor`, the recorded sender, on Claude Platform on AWS. Beside it, `subject` gives the caller's identifier. When `subject` is a role session's ARN, keep in mind that the session name might have been chosen by the caller.